**Q: I put `forceLoginOrgUUID` in our project's `.claude/settings.json`. That means nobody can log in to Claude Code with a claude.ai account outside our organization, correct?**

Not from that file. `forceLoginOrgUUID` pins claude.ai logins to your organization, and its scope is `Any file`, so the project file is an allowed location, as are `~/.claude/settings.json` and `.claude/settings.local.json`. Only managed settings enforce it, however. A copy in a user, project or local file doesn't give you enforcement. To have Claude Code enforce the pin, put `forceLoginOrgUUID` in the managed settings your organization deploys.